**WebSearch: backend searches per call**

WebSearch, the Claude Code tool that queries Anthropic's web search backend for result titles and URLs, isn't limited to one search each time Claude calls it. A single call may issue up to eight backend searches. Eight is the upper bound for one call, so a given call may use fewer than that.